Anyone proposing a Model Context Protocol (MCP) extension for official status faces a fixed licensing condition. Official extensions, the optional capabilities beyond the core protocol that are maintained by MCP maintainers, cannot be offered only on terms of the author's choosing. The legal requirements of SEP-2133 (created 2025-01-21, status Final) state that they MUST be available under the Apache 2.0 license.